Variant ranking and lead over baseline are the two things checked once a grader has been fixed partway through `/claude-api hillclimb` and all versions of the Claude-powered app have been re-graded. The loop carries on when the previous best variant is still first and its margin over baseline has held. A flipped ranking, or a margin that has collapsed into noise, means the prior rounds were tuned to the wrong signal. In that case the user is shown the before/after table along with a proposal to restart from baseline.